**I'm using the Zoom plugin from Anthropic's knowledge-work-plugins repo. If someone asks Claude to manage the lifecycle of a meeting, it gets sent over to the REST API skill, right?**

Yes, that's correct. The plugin's `zoom-mcp` skill instructs Claude to route to the REST API skill whenever a user needs meeting lifecycle management. That skill lives at `rest-api/SKILL.md` and is also referred to as `zoom-rest-api`. The reason given is a gap in Zoom MCP, the Model Context Protocol surface for Zoom: it currently has no deterministic tools for meeting CRUD, meaning creating, listing, updating and deleting meetings. Since MCP can't perform those steps deterministically, the REST API skill is where they get done.